**Q: I sent one message asking Claude to fix a syntax error in `primes.py` and expected the fix in the reply. What came back was a sentence and a request to look at the file. Did I configure the text editor tool wrong?**

Nothing is misconfigured. With `claude-opus-5-6` and the `text_editor_20250728` tool, the fix for this kind of prompt arrives in stages. The first response has `stop_reason: "tool_use"` and two content blocks: a text block saying Claude will look at the file, and a `tool_use` block whose input is `{"command": "view", "path": "primes.py"}`.

Return the file's contents in a `tool_result` block. Having seen the code, `claude-opus-5-6` identifies the error, such as a `for` line missing its colon, and issues a `str_replace` command to correct it. Your application then makes that edit and reports the result.